**Q: My MCP client failed while gathering its roots for a `roots/list` request. I assumed I must send an error back or the server will hang. How do I report it?**

You don't have to. In Model Context Protocol (MCP) version `2026-07-28`, a server asks for roots (the directories and files the client considers relevant) by returning an `InputRequiredResult` that contains `roots/list`. With that pattern the server is not waiting for a response, so it isn't left hanging. If an error occurs, the client does not need to replay the initial call with an error message. In the successful case, the client retries the call with the roots inside `inputResponses`.

Since Roots is deprecated as of `2026-07-28`, existing clients SHOULD plan a migration to tool parameters, resource URIs, or server configuration.